**Q: Fields on a `tool_use` block? And what is `toolset_name` for?**

A `tool_use` block in the `content` array of a Claude Messages API response represents a tool call. Along with `type: "tool_use"`, it has an `id` string, a `name` string of at least one character, an `input` map, and a `caller`. The default for `caller` is:

```json
{"type":"direct"}
```

`toolset_name` is optional and can be null. When the call is for a tool that is a member of a toolset, it gives the toolset family. The value is 1 to 64 characters long and matches the pattern `^[a-zA-Z0-9_-]+$`, meaning letters, digits, underscores and hyphens only.